**Q: If I run Claude Managed Agents with a self-hosted sandbox, everything the agent touches lives on my servers, including its memory, right?**

Only part of it does. With a self-hosted sandbox, tool execution and the sandbox filesystem stay on infrastructure that you control. Memory stores are the exception: Anthropic continues to store the contents of any memory store attached to the session, and those contents are copied into your sandbox for the session.

Managed Agents also respects the workspace geo configured in the Claude Console. Workspace geo is the setting that controls where data is stored at rest and where endpoint processing occurs. Where model requests are served is a separate matter, governed by `inference_geo` in the agent's model configuration, a per-session override, or the workspace default.